A registry abstractor wrote a list of variables for a lung-disease registry and wants the results laid out in the same sequence, so he can tick down his list without hunting.

In Anthropic's anthropics/healthcare repository, the clinical-note-extract skill of the healthcare plugin renders its review table that way: one row per schema variable, in schema order. The schema is the list of variables requested. The table has five columns, named variable, value, assertion, span and status. The span is the verbatim text from the note, and the assertion describes a finding, such as whether it is present. Two rows from the skill's sample table show the layout:

| variable | value | assertion | span | status |
|---|---|---|---|---|
| fev1_percent_predicted | 47 % | — | "FEV1 47% of predicted" | ✓ |
| home_o2 | true | present | "on 2L home O2" | ✓ |